**Newbie question: what are `kid` and `alg` at the top of my decoded Claude ID token, and do I need them?**

You do need them. Those header values name the key that signed the token. Signing in with Claude, which is in beta, publishes a key set at the discovery document's `jwks_uri`, `https://identity.anthropic.com/users/jwks.json`. Every key in that set has its own `kid` and `alg`, and you use the pair from the ID token's header to select the matching key.

The set holds two kinds of keys: P-256 elliptic curve keys for ES256 and RSA keys for RS256. Fetch them from `jwks_uri` rather than hardcoding them. Outside of an algorithm switch, accept only the algorithm that your app is set to.